# Why a Rust MCP client prints "Stopped after … tool-use turns"

A line in the form `[Stopped after {MAX_TOOL_TURNS} tool-use turns]` appears when the tool loop ran out of rounds while Claude was still requesting tools. The Rust client from the MCP (Model Context Protocol) "Build an MCP client" tutorial (2026-07-28 docs version) leaves those final requests unrun but still includes the text of the last reply in its answer. If that last reply asks for no tools, the line is omitted. The bound comes from the loop header in `process_query`:

```rust
for _ in 0..MAX_TOOL_TURNS {
    // collect text, run tools, request the next reply
}
```

The constant that sets the cap is `MAX_TOOL_TURNS`.